A security analyst is writing an internal review of Claude Code and wants to record that a malicious plugin cannot get code into the company's hook commands. She asks whether the block on variables like `LD_PRELOAD` supports that statement.

It does not. The sec-default mod refuses a person's plugin writes to ten variables that load code into child processes, but its README says of this: "That pin is a list, not a boundary." A person's plugin can start a process as the person by other roads, and other variables steer a child too, such as `PATH` and the home variables. The stated purpose is narrower: the pin keeps the organization's hook commands and tools from being re-pointed by accident or by a careless plugin, not by a hostile one. Her review should describe it in those terms.